**We already have a commitment with Anthropic. I heard we can put it toward Zocks. True?**

True. Zocks, the AI assistant for financial advisors that is powered by Claude, is available to buy through the Claude Marketplace, and an organization with an existing Anthropic commitment can apply that commitment to Zocks. The Marketplace listing for Zocks also invites prospective buyers to contact the team to find the right path for their organization.